The usage and cost reports gained new dimensions in two consecutive releases of Anthropic's `ant` CLI. Version 2.19.0, released on 2026-12-10, added filtering and grouping by claude.ai Project and by Project tag, and it also added support for Project tags in the Admin API. Version 2.20.0, released on 2026-12-14, then added chat and session tags to the same reports.